**Worked example: from a product listing page to a slide deck with Claude Managed Agents**

A developer wants an agent to read prices from a rendered web page, chart them, and deliver a spreadsheet and a slide deck. The agent works in a cloud sandbox, the isolated Linux container that Claude Managed Agents (beta) provides for `cloud` environments. The job is written in Python.

**Step 1: choose the interpreter.** Everything runs under `python3`, which is Python 3.11. Two things point to it. The Python package of Playwright, a browser automation library, is installed for `python3`. The common data and document libraries are installed only for that interpreter as well, and not for the other Python versions in the sandbox.

**Step 2: load the page.** Playwright drives Chromium, located at `/opt/pw-browsers/chromium`. The browser is not on `PATH`, yet no setup is needed: the sandbox sets `PLAYWRIGHT_BROWSERS_PATH` to `/opt/pw-browsers`, and the pre-installed Playwright packages for Python and Node.js find it there.

**Step 3: leave Playwright as it is.** The developer's first plan pinned a different Playwright version. That line is dropped, because another version would look for a browser build that the sandbox does not have. A proposed second pass in Firefox and WebKit is dropped too, since neither browser is installed.

**Step 4: analyze and export.** Each output maps to a library that is already present for `python3`:

| Task | Library |
| --- | --- |
| Clean and aggregate prices | pandas, NumPy |
| Draw the chart | Matplotlib |
| Write the spreadsheet | openpyxl |
| Build the slides | python-pptx |

For a written report or PDF handling, python-docx and pypdf belong to the same set.